# Questions about how Claude Approvals treats Claude's own accounts

Claude Approvals applies the rules in `.claude/approvals.yml` to pull requests. Claude can show up in those rules as a reviewer, as a counted approver, and as an author.

**When does Claude post an approving review?**
It can do so once the **Claude Approvals** check passes, provided that every rule that applies has `claude: approves` in its `verdict` and every changed file is covered. With `claude: comments` it withholds approval, and `claude: blocks` fails the check.

**Can a pull request pass the check with no person reviewing it?**
Yes. A seat set, written as `{ count: 1, from: bots }` under `seats`, lists the accounts that count. If `from` takes in Claude, as `bots`, `everyone`, and `bot:claude` do, and each applicable verdict is `approves`, Approvals can count Claude toward that set. Human review is then not needed for the check to pass.

**What does `bot:claude` match in a condition on `pr/authors`?**
`pr/authors` holds the accounts that wrote or pushed a commit and the account that opened the pull request. `bot:claude` can match Claude's apps there. On github.com, commits made and signed by a cloud session can match as well.

**Does a match show who directed the work?**
No. Approvals can't tell whose cloud session made a commit. Anyone who has write access can get a cloud session to commit code they chose, and that commit can match `bot:claude`.

**Why doesn't `"ALL pr/authors = bot:claude"` match a pull request that a person opened?**
With `ALL`, the list has to name every other account in `pr/authors`, and the opener is one of them. A version such as `"ALL pr/authors = [bot:claude, acme/payments]"` includes the team, but it also matches pull requests that team members wrote without Claude.